**Remote browsers: definition and what still runs locally**

"Remote browser" is the term, in the beta browser toolset of the Claude Python and TypeScript SDKs, for a browser that has no filesystem in common with the process running the SDK. Three typical cases are a browser in a separate container, a browser reached through a DevTools URL, and a browser supplied by a hosted browser service. Three controls keep executing in your own process in these setups: the URL policy, request interception, and the `confirm` approval callable.